# The Tool List and the Prompt Cache

Prompt caching in the Claude API reuses the prefix of a prompt, meaning the part at the start that stays the same between requests. The `tools` array sits at the very front of that prefix. An edit to the array therefore invalidates the entire cache, and for this reason `tools` is normally treated as fixed for the lifetime of a conversation. Two features let the set of usable tools vary while the cache is kept.

## Tool search

The tool search tool is a server-side tool with which Claude discovers tools dynamically from a large library, so the full set of definitions never has to be loaded into the context window. It suits applications that have many tools, of which only a few matter for any one request. The schemas that Claude discovers are appended to the request. Nothing is swapped out, and the prompt cache is preserved.

## Mid-conversation tool changes (beta)

With this feature the application adds and removes tools between turns while the cached prefix survives. Each change is a content block, `tool_addition` or `tool_removal`, carried by a `{"role": "system", ...}` message that is appended to `messages[]`. It needs the beta header `inline-tools-2026-09-15` or `mid-conversation-tool-changes-2026-07-01` (Bedrock Mantle and Vertex offer only the latter) and a supported model such as Claude Opus 5.6 or Claude Sonnet 5.6. Claude Sonnet 5 is not supported.

## Who decides

| Feature | Purpose | Decision maker |
|---|---|---|
| Tool search | Discovery | Claude finds what it needs in the library |
| Mid-conversation tool changes | Control | The application states that the tool set changed |

A mode switch, a newly available resource or a revoked capability calls for control.